A configuration file that still listed `claude-3-5-sonnet-20241022` or `claude-3-5-sonnet-20240620` in autumn 2025 faced a deadline of October 28, 2025, the scheduled retirement date for both IDs. Anthropic's recommended replacement was `claude-sonnet-4-5-20250929`, which is Claude Sonnet 4.5. The deadline and the recommendation both came from the August 13, 2025 announcement that deprecated the Claude Sonnet 3.5 models.